**When Google turns the token away**

At a small architecture practice, a contractor named Elise set up the Google side of Claude's keyless access. On the first test in Slack, Claude reports that the request was refused, and the refusal comes from the token step, before any bucket is touched.

In a Claude Tag Google Cloud identity connection, Claude presents a short-lived identity token to a workload identity provider, and the provider's attribute condition decides which tokens to accept. A refused token usually means that this condition didn't accept it. Elise checks in this order:

1. The organization ID in the condition. The **Connect a Google Cloud identity** dialog under **Cloud roles** shows it as **Tenant ID for tokens**.
2. The issuer URL, which should be `https://identity.anthropic.com/agents`.
3. The allowed audience. The token's audience is the value typed into the **Workload identity provider** field.